# How to rank connectors by write calls over a month

This how-to uses the Claude API's Get Connector Usage endpoint (`GET /v1/organizations/analytics/connectors`, a beta analytics endpoint for Claude Enterprise organizations, called with a `read:analytics` API key) to find the ten connectors with the most write calls in June 2026.

**1. Open the range.** Set `starting_date=2026-06-01`. This UTC date is inclusive, cannot precede 2026-01-01, and turns on rollup mode, in which each entity gets a single row aggregated over the whole range. Leave `date` out, because the two can't be combined.

**2. Close the range.** Set `ending_date=2026-07-01`. The end is exclusive, so June 30 is the last day counted. It works only alongside `starting_date`, may not be later than today, and may fall at most 366 days after the start.

**3. Pick the metric.** Set `order_by=write_call_count`. The other sort fields are `connector_name` (the default), `distinct_user_count`, `read_call_count` and `unclassified_call_count`; anything else returns 400. The three call-count fields also return 400 when the dates include a day before 2026-05-29, which June avoids.

**4. Leave the direction alone.** When `order_by` names a metric, `order` defaults to `desc`, so the largest values come first. Send `order=asc` to see the least-used connectors.

**5. Cap the page.** `limit` accepts 1 to 1000 and defaults to 100.

```
GET /v1/organizations/analytics/connectors?starting_date=2026-06-01&ending_date=2026-07-01&order_by=write_call_count&limit=10
```

The first page is the top ten. For the next ten, repeat the request with `page` set to the response's `next_page` value, an opaque cursor that is passed back unchanged.